Keiko built an onboarding project in Claude for new hires at a logistics company, and she wants to know whether people really open it or only glance at its summary. A plain count of views would mix the two together.

The Claude Compliance API feed at `GET /v1/compliance/activities` records each view of a Claude project as `claude_project_viewed`, with the project's tagged ID in `claude_project_id`.

```
GET /v1/compliance/activities?activity_types[]=claude_project_viewed
```

The boolean `preview_only` says whether only the project's summary metadata was viewed rather than the full project. When it is `true`, the viewer saw just the summary, and when it is `false`, the full project was viewed. The field is optional and nullable, so the developer who builds her report puts records with no value in a third column.